Header-only injection, written `{"header": true}` in `injection_location`, limits a Claude Managed Agents environment-variable vault credential to substituting its secret into request headers. It fits most services, which read an API key from a header.

```json
{"injection_location": {"header": true}}
```

Of the two locations, the body is the broader exposure surface: request bodies are often assembled from content the agent is working with. Leaving it out makes header-only the narrower configuration.